**Does Claude read every Markdown file bundled in an Agent Skill the moment the Skill triggers? I've been afraid to add reference docs for that reason.**

No. Agent Skills use progressive disclosure, meaning that detail files are loaded only when a task calls for them. In the "high-level guide with references" pattern, `SKILL.md` carries the YAML frontmatter, a brief quick start and links to the longer material:

````markdown
---
name: pdf-processing
description: Extracts text and tables from PDF files, fills forms, and merges documents. Use when working with PDF files or when the user mentions PDFs, forms, or document extraction.
---

# PDF Processing

## Quick start

Extract text with pdfplumber:
```python
import pdfplumber
with pdfplumber.open("file.pdf") as pdf:
    text = pdf.pages[0].extract_text()
```

## Advanced features

**Form filling**: See [FORMS.md](FORMS.md) for complete guide
**API reference**: See [REFERENCE.md](REFERENCE.md) for all methods
**Examples**: See [EXAMPLES.md](EXAMPLES.md) for common patterns
````

Claude opens `FORMS.md`, `REFERENCE.md` or `EXAMPLES.md` only when it needs one of them.